A person who wants to take over Claude's browser but finds that it has stopped can ask Claude to reopen the page. An open page is the condition for the takeover option to appear, so without one it isn't shown. The option is labeled "Take control" and belongs to the cloud browser, which Anthropic hosts on its servers and is gradually releasing in beta on Pro, Max, and Ultra plans.